**"Tamper-evident" sounds like marketing. What mechanism is Access Transparency actually relying on?**

It relies on a transparency log, the same technique that Certificate Transparency and the Go module checksum database are built on. Entries are only ever appended. Each time the log grows, the operator signs a checkpoint, a short statement that commits to all entries so far through a Merkle tree hash.

Whoever keeps a checkpoint can later demand proof that the current log still holds everything that checkpoint covered, unchanged and in the same order. A removed or rewritten entry therefore cannot escape a verifier who kept a checkpoint covering that entry. The guarantee depends on that kept checkpoint, so store the ones you verify. Anthropic's log for Access Transparency events is in beta and is read through the Compliance API.